Reconciling a month of QuickBooks data calls for both a summary view and line-item detail. For the summary, Claude is told to pull the Profit and Loss report for the target month. For the detail, it is told to pull the Transaction List by Date report, and an equivalent transaction register is also acceptable. These two reports are the ones specified by the QuickBooks reconciliation reference of month-end-prep, a skill in Anthropic's small-business plugin in anthropics/knowledge-work-plugins.